**A push to the default branch with no prompt**

You may see Claude Code push to your current repository, even to its default branch, with no approval request, or open a pull request there because the task called for it. Meanwhile certain operations, such as a push with a secret or a pull request aimed at a different repository, are stopped. That combination is the default behavior of auto mode, in which a classifier screens tool calls rather than prompting you each time.